Spelling depends on position in the vault and repository calls of the Claude Managed Agents (beta) PHP SDK: array keys take snake_case and named arguments take camelCase. So `auth` contains `mcp_server_url` and `access_token`, while `vaultID` and `displayName` label arguments. A mounted GitHub repository's token has both spellings. Inside a `resources` entry it is `authorization_token`, and as an argument of the update method it becomes `authorizationToken`.

```php
$repo = [
    'type' => 'github_repository',
    'url' => 'https://github.com/org/repo',
    'mount_path' => '/workspace/repo',
    'authorization_token' => 'ghp_your_github_token',
];

$client->beta->sessions->resources->update(
    $repoResourceId,
    sessionID: $session->id,
    authorizationToken: 'ghp_your_new_github_token',
);
```